To let selected Claude Code self-hosted runners on Kubernetes bypass the self-hosted Agent Proxy (public beta) and reach the Anthropic API on port 443, start them with the label `direct-api: "true"` and a `hostAliases` entry for `api.anthropic.com`, leaving `egress: agent-proxy` in place. Their sessions can then reach the API directly as well. Copy the `ipBlock` version of the `claude-runner-egress` policy, change these fields, and apply it, with `<api-range>` standing for the Anthropic API's IPv4 inbound range:

```yaml
metadata:
  name: claude-runner-direct-api
spec:
  podSelector:
    matchLabels:
      direct-api: "true"
  egress:
    - to:
        - ipBlock:
            cidr: <api-range>
      ports:
        - port: 443
          protocol: TCP
```

The resulting policy is `claude-runner-direct-api`.